# Worked Example: An NDA Request with No Template Configured

A business team asks in-house counsel for a non-disclosure agreement (NDA) with a company the organization has not dealt with before. Counsel uses the `/legal-response` skill from Anthropic's Legal Productivity Plugin:

```
/legal-response nda
```

Suppose that no NDA template exists in local settings and that none of the skill's escalation triggers applies (a counterparty that is a competitor would be one). The skill has Claude report that no template was found, offer to help create one and provide a reasonable default structure.

**Gathering details.** For an NDA request, Claude is told to ask for the requesting business team and its contact, the counterparty's name, the purpose of the NDA, whether it is mutual or unilateral, and any special requirements. Counsel names the team and the counterparty, states the purpose, chooses mutual and adds no special requirements.

**Setting the tone.** The skill gives four factors. On audience (internal or external, business or legal, individual or regulatory authority), a reply to the requesting team is internal and business-facing. On relationship (new counterparty, existing partner or adversarial party), the other company is a new counterparty. On sensitivity (routine inquiry, contentious matter or regulatory investigation), this request is routine. On urgency (standard timeline or expedited response), counsel picks the standard timeline.

**Creating a template.** Counsel wants a reusable version, which brings in Step 6. Claude is told to walk through the skill's Template Creation Guide, present the finished template for review, and suggest saving the approved template to local settings for future use.

The draft is not legal advice, and the skill says a qualified legal professional should review it before it is sent.